Evaluating and scaling AI across the whole of T. Rowe Price is a responsibility assigned to one group under the investment firm's AI leadership model, the structure that also covers its work with Claude. That group is the firm's enterprise hub for AI and data innovation. Its name is T. Rowe Price Labs, and its role was described in the September 10, 2026 announcement from T. Rowe Price and Anthropic.